**integration-tracker.yaml**

The `integration-management` skill in Anthropic's claude-for-legal repository stores its state in a per-deal file called `integration-tracker.yaml`, which is created when the skill runs with `--init`. The file lives here, with `[code]` standing for the deal code:

```
~/.claude/plugins/config/claude-for-legal/corporate-legal/deals/[code]/integration-tracker.yaml
```

The skill both reads and writes this file. After any write, it tells Claude to show a summary of the changes and to surface any new flags.